**Showing whoever is talking in a Zoom Custom UI window**

A view that tracks the current speaker needs no per-user binding in the Zoom Meeting SDK for Windows, because one element type switches speakers by itself. Per the partner-built Zoom plugin in the anthropics/knowledge-work-plugins repository, the app makes the element with `CreateVideoElement`, casts the result, and then positions, shows and starts it:

```cpp
IActiveVideoRenderElement* pActive = dynamic_cast<IActiveVideoRenderElement*>(pElement);
pActive->SetPos(rect);
pActive->Show();
pActive->Start();
```

Calling `Stop()` later pauses it. The type to pass to `CreateVideoElement` for this behavior is `VideoRenderElement_ACTIVE`, the active speaker element.